Writes through a connector are possible during a Claude Code cloud scheduled task run whenever that connector is included, and a new task starts with every MCP connector you have connected. Trim the set down to what the job requires before creating the task, which is a research preview feature earlier known as a routine. To remove connectors, expand **Advanced settings** in the creation dialog and open the **Connectors** tab.